**An empty folder and a project ID for the EFS Google Cloud setup**

Prepare an empty folder and have your Google Cloud project's ID ready when you reach the download stage of customer-owned storage setup for Enterprise Frontier Safeguards (beta). The ID is requested here even though an earlier stage of the Claude Console's **Connect storage** dialog used the project's number. Choose **Terraform**, type the ID, and download the setup file into the empty folder, which is also where the commands run. Two of them are `terraform` commands that the dialog shows with your values. The downloaded file is `customer-bucket-setup-gcs.tf`.